Before a dairy cooperative's developer writes any code, he needs something that connects Claude to the desktop where milk deliveries are logged. He is about to build the screen capture and mouse control from nothing.

In the Claude Python and TypeScript SDKs, that piece is called a driver: a subclass of `BetaAbstractComputerToolset20260801`, the beta class for the computer use tool. The place to start is a driver from a partner integration. If he decides to write his own, the claude-quickstarts repository has a minimal example to learn from, in both Python and TypeScript, at https://github.com/anthropics/claude-quickstarts/tree/main/computer-toolset. That example controls a desktop over VNC. It isn't production code, so he should read it for the shape of a driver and not ship it unchanged to the cooperative's depots.